A clinical operations analyst spots a figure in an appendix of a trial forecast and cannot find it among the statements listed for checking. She wants to know how much of the report the extraction step actually reads.

The Clinical Trial Forecast skill in Anthropic's anthropics/life-sciences repository states the input on the last line of its claim-extraction prompt:

```
REPORT: the whole of report/claims_source.md (the report up to its first Appendix heading).
```

The step, which lists the report's headline claims for the checkers, takes all of `report/claims_source.md`. That file holds the report up to its first Appendix heading. A figure that appears only after that heading lies outside the step's report input, which would explain why the analyst does not see it listed.